"My server runs in a container with no public address, so what URL does Claude use?" asks an engineer building a greenhouse-monitoring assistant. He is trying MCP tunnels on Claude Platform, a research preview feature that connects Claude to a private MCP server. The answer comes from the routes in the tunnel proxy's config. The quickstart stack has this one:

```yaml
routes:
  echo: http://hello-mcp:9000
```

The key on the left is a subdomain of the tunnel's domain. The value on the right is the sample server's container, `hello-mcp`, on port 9000. Together they make the sample reachable from Claude at `https://echo.<your-tunnel-domain>/mcp`, while nothing listens on a public port. With a tunnel domain that looks like `abcd1234.tunnel.anthropic.com`, the address would be `https://echo.abcd1234.tunnel.anthropic.com/mcp`.